An executive assistant lists what ate her week and wonders which chores she could hand off. File creation in Claude, which lets Claude create and edit spreadsheets, documents, presentations and PDFs directly, saves time on five kinds of work:

1. Combining data from different PDFs, websites and spreadsheets.
2. Transforming content between formats, such as a text document into slides or a PDF into a spreadsheet.
3. Handling repetitive calculations or formulas instead of rebuilding the same model structure each time.
4. Creating multiple related documents, such as a report, presentation and spreadsheet, with consistent data.
5. Standardizing inconsistent information by cleaning formats, merging duplicate entries or normalizing naming conventions.

Her vendor list with repeated names matches the fifth kind, and the PDF price sheet she retyped matches the second. She can give Claude those files and ask for a clean spreadsheet.